**It's Friday evening. I pushed a bad setting to self-hosted Claude Managed Agents on Kubernetes, the new pods won't start, but the old ones are still up. Safe to leave until Monday?**

No, fix it now. When the new servers can't start, the old servers keep the old settings only until they restart, so their being up is temporary protection. Correct `server.config` in your values file, then rerun `helm upgrade` from the installed release's archive with every values file and `--set` value you currently use. Restart and verify:

```bash
kubectl -n cma-server rollout restart deployment -l anthropic.com/role=server
kubectl -n cma-server rollout status deployment -l anthropic.com/role=server --timeout=5m
```

Stay until the status check succeeds.